**`Disabled in ~/.claude/settings.json but still loads`**

A plugin's row in `claude plugin list` and in `/plugin` shows this message when your user-level `false` is overridden by a `true` in a higher-precedence Claude Code settings source. A full example:

```
Disabled in ~/.claude/settings.json but still loads — project settings enable it, which overrides your user setting
```

The message names the overriding source: `project`, `project, gitignored` for `.claude/settings.local.json`, `cli flag`, or `managed`.